**What do I actually get if I add Print on Demand Listings for Etsy to Claude?**

One connector and five skills. The connector is called Makebox, and it connects to `mcp.makebox.ai`. Each skill handles one task for sellers of print on demand (POD) products:

- `check-design-rights` screens a design or quote for things like brands, characters and song lyrics.
- `check-pod-products` reviews the text of your Printify products and lists what to fix first.
- `find-pod-keywords` finds Etsy keywords and tags for a design or theme.
- `write-many-pod-listings` writes listing text for up to 20 Printify products at once.
- `write-pod-listing` writes the title, 13 tags and description for a single product.